To send someone else's work to Anthropic, PBC for the claude-tag-plugins project, a contributor keeps it apart from their own Contributions (their original submitted work) and labels it conspicuously as "Submitted on behalf of a third-party: [named here]". The submission gives complete details of where the work came from and of every license or other restriction the contributor personally knows of, such as related patents, trademarks and license agreements, though not only those. This route for non-original work is Section 7, "Third-Party Work", of the Individual Contributor License Agreement v2.2 in CLA.md.